**Q: Now that cash-flow-snapshot reads ledgers, Shopify and Ramp, I take it my CSV export is obsolete and the old rules have been replaced?**

Neither has happened. With the extra data inputs, the cash-flow-snapshot skill in Anthropic's small-business plugin keeps the CSV path fully supported, and that path still produces the same forecast.

The other core rules also hold. Confidence bands still come from each customer's historical payment variance. Risk flags still name the specific customer, the amount and the days overdue. The instruction "Never invent a number" remains as well, so a system that returned nothing is reported by name as unavailable.